Two event types in Claude Managed Agents have no dot in their names, and the same two cannot be fetched after the fact. A developer who watched text fragments arrive on a live stream and then lists the session through `GET /v1/sessions/{id}/events` finds no trace of them. Everything else is named as `{domain}.{action}`, such as `agent.message`. The stream-only exceptions are the live-preview events `event_start` and `event_delta`.